**`Mcp-Param-{Name}` value conversion in MCP Streamable HTTP**

`Mcp-Param-{Name}` is the HTTP header through which a Model Context Protocol (MCP) client mirrors a tool parameter that the server annotated with `x-mcp-header`. Under the Streamable HTTP transport in protocol version 2026-07-28, clients MUST encode the value before placing it in the header, which ensures safe transmission and prevents injection attacks. Encoding begins with conversion to a string:

- `string`: the value is used as-is.
- `integer`: the value becomes its decimal string, such as `42` or `-7`.
- `boolean`: the value becomes lowercase `"true"` or `"false"`.